Before writing any application code, Nadia wants a quick terminal check that her new key can fetch one plugin's record from her university's Claude Enterprise organization.

A single curl command against Get Plugin, an endpoint of the Claude API's Plugins API, does the job:

```bash
curl https://api.anthropic.com/v1/organizations/plugins/$PLUGIN_ID \
    -H 'anthropic-version: 2026-10-21' \
    -H "Authorization: Bearer $ANTHROPIC_API_KEY"
```

She sets `PLUGIN_ID` to the Plugin's ID, which is prefixed `plugin_`, and `ANTHROPIC_API_KEY` to her key, which travels as a bearer token in the `Authorization` header. The key must be an Admin API key with `read:plugins` or `read:org_audit`, or a Compliance Access Key with `read:compliance_org_data` while the Compliance API is enabled. The `anthropic-version` header is needed here because the command omits the optional `anthropic-beta: ce-plugins-2026-09-01` header. A successful call returns a 200 with a Plugin object.